An event-planning agency's weekly digest lists which projects were busy and who last worked in them. A coordinator complains that her conference project looks quiet, although its chats continued for days after they moved into a sandbox where Claude runs code.

Such messages, sent after a chat moves into a Cowork cloud session, were among those that the Claude Enterprise Analytics API left out. A fix scheduled for November 24, 2026 was to count most of them, in data for November 20, 2026 (UTC), and later.

Get Chat Project Usage could then show more projects and higher `message_count`, `distinct_conversation_count`, and `distinct_user_count`. List User Activity filtered by `project_id` could show more users, higher `message_count` and `distinct_conversation_count`, and a later `last_activity_date`. The digest's developer should pull those days again. Days before November 20 were not recounted.